The `fast-mode-2026-02-01` beta header changes how Claude Opus 4.6 handles `speed: "fast"`. That model does not support fast mode, Claude's faster-output option, and unsupported models normally return an error. With the header attached, though, the Claude Opus 4.6 request succeeds, runs at standard speed, and reports `"standard"` in `usage.speed`. The header does not help on Claude Models on Google Cloud (Anthropic managed): there the same request gets a `400` error.